**I'm new to multi-agent setups. When the single-agent-loop-kit support desk made diagnostics a tool, how did the router learn to use it? Did someone have to rewrite its prompt?**

The router's prompt, `app/prompts/router.md`, needed two edits in the v1 change of the as-tool run. Diagnostics was removed from the list of specialists. One paragraph was added, and it tells the router to call the `diagnose_device` tool and to ask for the serial number when it is missing. That instruction matches the tool's definition in `app/orchestrator.py`, where `serial` is a required parameter and a call without a serial number is refused in code.